A lawyer at an architecture firm with offices in several countries asks why a contract reviewer would need to know where her company operates before commenting on ownership terms. The ip-clause-review skill, in the ip-legal plugin of Anthropic's anthropics/claude-for-legal repository, takes this from the practice profile, the plugin's `CLAUDE.md` file that Claude is told to read before the agreement. For this skill the profile supplies three things: the jurisdiction footprint, who approves deviations and at what severity, and the work-product header to prepend to outputs.

The jurisdiction footprint answers her question. According to the skill, it affects four matters: whether moral rights waivers are enforceable, whether work-for-hire applies, whether implied assignment fills a gap, and how broad license grants can be. The profile is kept at `~/.claude/plugins/config/claude-for-legal/ip-legal/CLAUDE.md` and is written by running `/ip-legal:cold-start-interview`.